A tax exemption is available to organizations using Claude for nonprofits, Anthropic's nonprofit pricing on the Team and Enterprise plans. The organization submits its tax exemption certificate through Anthropic support. Doing so has two results: a refund is issued, and the exemption is applied to future invoices.